The ranking algorithm of the discover-brand skill in Tribe AI's Brand Voice plugin scores each discovered brand source on five factors, applied in order of priority. Recency comes first with a weight of 30%, explicitness second with 25%, and authority third with 20%. The remaining two factors are specificity at 15% and cross-source consistency at 10%. Recency concerns how recently a document was updated, explicitness whether it defines the voice outright, and authority who in the organization wrote it.